Before a coworking-space app lets its room-booking cleanup agent work alone on Sunday nights, the developer wants a list of every step where it might stop and ask a person. For a scheduled deployment in Claude Managed Agents (beta, `managed-agents-2026-04-01`), meaning an agent whose sessions are created by a cron schedule, two kinds of tool call pause for approval:

- Calls under `always_ask`. This is the default for MCP tools, so the app's MCP calendar tools belong here unless their setting was changed.
- Calls under `auto` when no determination is reached.

Either kind holds up the run until something answers, and no client is connected at fire time. The developer answers them from a `session.status_idled` webhook handler. With async tools enabled, that webhook might not fire for such a call, so the events of `running` sessions must be listed as well.